A developer building a Zoom integration has to know which OAuth permission goes with each API call, whether the call belongs to Contact Center, Docs, Marketplace or another Zoom product. Zoom documents these granular scopes at developers.zoom.us/docs/integrations/oauth-scopes-granular/. An endpoint-to-scope mapping drawn from that page ships with the Zoom plugin for Claude, found in `partner-built/zoom-plugin` of the anthropics/knowledge-work-plugins repository on GitHub. The mapping is the OAuth skill's reference file named `granular-scopes.md`.